**Can I set `limit=10000` on the Compliance API Activity Feed to cut down on round trips? Also, two events share a timestamp and I'm curious what decides which comes first.**

10,000 is over the ceiling. On `GET /v1/compliance/activities`, `limit` caps how many activities a single response contains, and its maximum is 5,000. Leave it out and the default is 100. For anything larger than one response, page through using the returned `last_id` and `has_more`.

Ordering is newest first by `created_at`, and when two activities have the same `created_at`, the activity ID breaks the tie. Remember that `limit` is a cap: a page may hold fewer activities even though `has_more` is `true`.